**Q:** If linking fails partway in Claude Platform linked billing, is there a half-created connection I need to clean up? I'm also fuzzy on what "connection" means.

**A:** A connection is the record that ties a customer's Claude organization to one of your app's user profiles. When `auth.claude.com` returns a linking error such as `access_denied` or `user_profile_already_linked`, that attempt makes no connection, so it leaves no new record behind.

Handle these errors in two places: on your app's redirect URI, and in the response from the code exchange. Linked billing belongs to Claude Platform OAuth, which is in beta, so this behavior can change.